**I'm pretty new to this. I registered our Idira Secure Workload Access issuer for the Claude API and copied the URL carefully, I think, but the Console says `jwt_issuer_mismatch`. What did I get wrong?**

Compare two strings character by character: the `iss` claim in your JWT-SVID (the short-lived token that Secure Workload Access, or SWA, issues) and the `issuer_url` on your Workload Identity Federation issuer. First confirm that `iss` really is your SWA trust domain's issuer URL. If so, set `issuer_url` to that precise value. A trailing slash counts as part of the value, so keep it in `issuer_url` when `iss` has one.